**A tag name that your organization never defined**

Every name sent in `tags` on a Claude Admin API project tags request (beta) has to be a tag key defined in claude.ai's settings. A near match, such as a misspelled name, doesn't count. Listing the organization's tag keys shows the exact `key` to copy. When a name has no matching tag key, the response is a `400` whose `error.details.error_code` is `unknown_tag_key`.